An associate at an investment firm loses most of an afternoon each time a new stack of documents arrives for review. He asks whether any company serving firms like his has reported shortening that work, and by how much.

Anthropic's case study on BlueFlame AI gives a figure. BlueFlame, a small North American financial services company that builds on the Claude Platform, used Claude to reduce document analysis time from more than 4 hours to minutes. The case study's headline version of the result is "Minutes not hours." The number is a result reported for BlueFlame's platform, whose listed features include automated processing of deal room documents, the files gathered for reviewing a private equity transaction. The case study says "minutes" without giving an exact count, so the associate should cite it as 4+ hours reduced to minutes.